The QuickDesign skill (anthropics/claude-plugins-community) takes a position on Claude Code's auto mode, which it quotes as "minimize interruptions, prefer action over planning". In the skill's reading, auto mode optimizes for low-cost reversible work such as file edits, research and planning. It does not bypass the paid-generation gates, which are the confirmation points the skill places around image and video jobs that spend credits. On cost-bearing actions, the skill says it takes precedence.